**Activating custom instructions on a project brought from claude.ai**

When a project copied from claude.ai into Claude Desktop in third-party (3P) mode isn't yet following its custom instructions, they may still be awaiting approval. The user finds the project on the **Projects** page, opens its page, reads the instructions displayed there, and accepts them; only then are they in effect. The chats that were copied along are listed in the sidebar. Both results come from the claude.ai import.